Halfway through speaking a prompt into Claude for iOS, a real estate agent is interrupted by a buyer who walks up with a question about the garage. The microphone has caught half a listing description and part of their exchange. She would rather throw it away than send Claude a jumble.

Dictation, the feature in Claude for iOS and Android that turns spoken words into a text prompt, has a way out for this moment. Two icons matter once she has tapped the microphone and started talking. The arrow icon sends the prompt to Claude. The "X" icon cancels it without sending. She taps "X", finishes with the buyer, then taps the microphone icon on the right of the chat input field again and dictates the description from the start, using the arrow icon this time.